Knowing a server's address and being able to sign in to it are handled by separate objects in Claude Managed Agents, a beta feature. The address lives on the agent, and the credentials are kept in a vault, a credential store that the session brings along. If the agent declares `https://api.githubcopilot.com/mcp/`, the session needs a vault holding a credential for that URL. In Ruby, the keyword that makes the attachment is `vault_ids:`.

```ruby
# On the agent: URL only, no auth
mcp_servers = [{type: "url", name: "github", url: "https://api.githubcopilot.com/mcp/"}]

# On the session: credentials
client.beta.sessions.create(
  agent: {type: "agent", id: agent.id, version: agent.version},
  environment_id: environment.id,
  vault_ids: [vault.id]
)
```